**Q: I run a load balancer in front of an MCP server. Can I rate-limit event traffic per event type without reading JSON bodies?**

Yes, by keying on the `Mcp-Name` header. Under the MCP Events extension proposal (SEP-3415, created 2026-10-05), a client that sends `events/poll`, `events/stream`, `events/subscribe` or `events/unsubscribe` over the Streamable HTTP transport MUST set `Mcp-Name` to the value of `params.name`, which is the event name. SEP-2243 defines the header, and `params.name` is the same field that the core protocol uses for `tools/call` and `prompts/get`.

A poll for the `incident.created` event includes these headers:

```http
POST /mcp HTTP/1.1
Mcp-Method: events/poll
Mcp-Name: incident.created
```

Intermediaries and load balancers can then route and rate-limit by event type without parsing the request body.